Gateway rejections of an old mTLS (mutual TLS) client certificate affect Claude Code differently depending on their form. If the gateway refuses the certificate by resetting the connection or by rejecting the TLS handshake, Claude Code re-reads the certificate and key files. If requests keep failing with an HTTP error after you have replaced the files, restart Claude Code so that it loads the new certificate and key.